Claude Opus 5.6 matches Claude Opus 4.6 on size limits, with a 1M-token context window and 128K max output, and differs on four other points. Its price per million input / output tokens is $4 / $20 against $5 / $25. Its knowledge cutoff is October 2026 against May 2025. Adaptive thinking, where the model decides how much to think, is always on. Its default effort on the Claude API is `medium`, while Claude Opus 4.6 defaults to `high`.